**Q: So I've been poking around the computer toolset in the beta Messages API for Claude, and I'm wondering: can the left button be pushed down and kept down, then let go later as a separate step?**

Yes, two actions cover the two halves. `left_mouse_down` presses and holds the left mouse button at the current cursor position, and its input type is `BetaComputerLeftMouseDownInput`. `left_mouse_up` releases the left mouse button, and its input type is `BetaComputerLeftMouseUpInput`.

Each arrives as its own `tool_use` block with `toolset_name: "computer"`: `BetaComputerLeftMouseDownToolUseBlock` has `name: "left_mouse_down"`, and `BetaComputerLeftMouseUpToolUseBlock` has `name: "left_mouse_up"`. The press happens wherever the cursor is at that moment.